An account director at a marketing agency shares campaign mockups, built as Claude artifacts, with clients. She wants to know how much feedback comes from clients versus her own staff, and her developer has been guessing by comparing email domains.

The Compliance API flags this directly. In `GET /v1/compliance/activities`, the `claude_artifact_commented` activity records comment activity on a published artifact, and its `actor_outside_organization` field is true when the person who acted belongs to a different organization than the artifact's owner organization. Someone invited by email who accepted commenter or editor access is one example.

```json
{
  "type": "claude_artifact_commented",
  "comment_action": "reply",
  "actor_outside_organization": true
}
```

The field is an optional boolean and is absent on older events. The developer should treat absence as false rather than as an error.